Someone on a paid plan who works in Claude Design, Claude for Microsoft 365, or Claude Tag does not have to leave that product to use Fable. The same is true in Claude Code, in Claude Cowork, and in the web, mobile, and desktop apps (Claude on the web, Claude Mobile, Claude Desktop). All eight of these products offer access to the Claude Fable models, which are Fable 5.2, Fable 5.1, and Fable 5.